The fhir-developer-skill in Anthropic's anthropics/healthcare repository shows a validation pattern for `POST /Observation` in Python/FastAPI and TypeScript/Express. Failures return status 422, content type `application/fhir+json`, and an OperationOutcome body. A missing `status` uses severity "error" with issue code "required", and an invalid status uses "error" with code "value". The FastAPI version:

```python
from fastapi import FastAPI
from fastapi.responses import JSONResponse

app = FastAPI()

def operation_outcome(severity: str, code: str, diagnostics: str):
    return {
        "resourceType": "OperationOutcome",
        "issue": [{"severity": severity, "code": code, "diagnostics": diagnostics}]
    }

VALID_OBS_STATUS = {"registered", "preliminary", "final", "amended",
                    "corrected", "cancelled", "entered-in-error", "unknown"}

@app.post("/Observation", status_code=201)
async def create_observation(data: dict):
    if not data.get("status"):
        return JSONResponse(status_code=422, content=operation_outcome(
            "error", "required", "Observation.status is required"
        ), media_type="application/fhir+json")

    if data["status"] not in VALID_OBS_STATUS:
        return JSONResponse(status_code=422, content=operation_outcome(
            "error", "value", f"Invalid status '{data['status']}'"
        ), media_type="application/fhir+json")
    # ... create resource
```